A developer who has built a debugging setup, a deployment pipeline, or a testing harness may want others to have it. Teams often need internal tools and data sources connected through Model Context Protocol (MCP) servers with the same security and configuration protocols. Framework authors and technical leads may have several customizations that work together and belong in one package. Anthropic labels these needs sharing workflows, connecting tools, and bundling customizations, and it names all three as use cases for Claude Code plugins.